**Which review prefixes accept only new objects?**

Two do: `review-summaries/*` and `review-notices/*`. In the Terraform setup for a customer's Amazon S3 bucket under Enterprise Frontier Safeguards (EFS), the review role's writes to them must carry `If-None-Match` and use SSE-KMS with the bucket's key, and they are unavailable to the source identity `anthropic-efs-review-removal`. A third prefix, `review-cases/*`, differs, because a write there needs SSE-KMS with the key but no `If-None-Match`. The create-only rule lives in the statement `ReviewCreatesSummariesAndNotices`. It is shown in a copy published for review only; the customer runs the file from the **Connect storage** dialog box.